A price usually rests on conditions that may prove false once work begins. If the proposal already says what follows in that case, for instance an added charge or a separate quote, a would-be dispute becomes a change order (an adjustment to the job) agreed in advance. That is the reasoning given in Anthropic's Small Business plugin, whose proposal-builder skill calls for each such condition and its consequence to be written in language meant for the customer, under the heading "Assumptions".